Staged work, where one agent's output files become another agent's input, fits a Claude Managed Agents (beta) multiagent session as well as parallel review does. Take a batch of documents. The first stage yields a JSON file for every document, from a fast extractor that could run on Claude Haiku 5.5. In the second stage a verifier compares each JSON file with the document it came from. The coordinating agent finishes by applying the corrections and saving the final table under `/mnt/session/outputs/`. This is the lead-plus-specialists shape used as a pipeline, with file paths written into every delegated task.